`claude-opus-4-20250514` (Claude Opus 4) and `claude-sonnet-4-20250514` (Claude Sonnet 4) shared one deprecation announcement, dated April 14, 2026, and one scheduled retirement date on the Claude API, June 15, 2026. Their recommended successors were different. Anthropic advised users of Claude Opus 4 to migrate to Claude Opus 4.8, and users of Claude Sonnet 4 to migrate to Claude Sonnet 4.6.